**A 400 error when capping a session that already exists**

If a Claude Managed Agents (beta) session was started with no spend cap, a later attempt to give it one returns a 400 error. The decision to cap spend therefore has to be made in the request that creates the session. Once a cap exists, the developer can set a different value or drop it whenever needed, and work that had paused at the cap picks up again. These are the lifecycle rules of the session `budget`.